Tomás, a sales analyst, cannot get the CRM tool to connect in Claude. His administrator is about to open a ticket with the CRM vendor, assuming its login service turned him away.

A look at the Compliance API feed (`GET /v1/compliance/activities`) can save that ticket. The `mcp_server_managed_auth_token_exchanged` activity covers access-token attempts for MCP servers under enterprise managed authorization (auto-connect), and Tomás's entry includes:

```json
{
  "type": "mcp_server_managed_auth_token_exchanged",
  "outcome": "failure",
  "error_type": "connector_scope_not_granted"
}
```

The value "connector_scope_not_granted" is a refusal made before any token exchange was attempted. It means the organization's role configuration grants no scopes on this connector, so the cause lies in the organization's own role setup. Most refusals that come before an exchange are not reported at all; this one and "identity_assertion_refused" are the two exceptions.